Levers that change what a model can do go after levers that leave quality untouched, because overshooting a tradeoff costs quality. A Claude API cost report might thus number a prompt caching diff first, an effort reduction second and a model change third, tagging them, for instance, *applied and measured*, *proposed* and *needs an eval*. In the `/claude-api cost-optimize` workflow, this numbering (free wins, then effort and budgets, then model) is called application order, and it governs the proposed changes list.